To look up one specific execution thread of a Managed Agents session on Amazon Bedrock, send a GET request to `/anthropic/v1/sessions/{session_id}/threads/{thread_id}`, filling in the session's ID and the thread's ID. The operation behind this route is called Get Session Thread (Amazon Bedrock), and it belongs to the beta Managed Agents part of the Claude API.